**A plugin missing on the first automated run**

Nadia's nightly job starts Claude Code on a fresh build machine with `claude -p`. The prompt relies on a plugin that gets fetched at startup. On a new machine's first run the plugin seems absent, yet a later run on that machine has it.

Claude Code 2.1.335 (December 3, 2026) changed this behavior. Plugins fetched during a headless first start, meaning a non-interactive start with `-p` or through the Agent SDK, may not load until a later start or an SDK reload.

Nadia's job shouldn't count on such a plugin during that first start. With `-p`, she can start Claude Code once so that the fetch happens and do the real work in a later start. A teammate who drives Claude Code through the Agent SDK has two routes: a later start or an SDK reload.